A federation rule in Anthropic's Workload Identity Federation decides which SPIFFE ID gets access to the Claude API, through the `subject_prefix` field in its `match` block. For an Idira Secure Workload Access (SWA) workload that uses a token provider (a function fetching the JWT-SVID identity token from the SWA Agent) in place of spiffe-helper, the rule must match the workload's own SPIFFE ID. That ID can differ from the one SWA assigns to spiffe-helper.